Every Friday, Hannah pastes the same long set of instructions from a notes file to have Claude check the week's new graphics at the museum where she manages communications. Some Fridays she forgets.

Once the rules and grouping of the audit are right, she can save them as a skill, a stored set of instructions that reduces the check to one line. She can then set that skill as a scheduled task in Claude Cowork, so Claude runs the same audit on whatever is new in the folder and posts the summary to a Slack channel. One request covers both steps:

```
Save this as a skill called brand-compliance-audit, then schedule it to run every Friday at 2pm and post the summary to #brand-ops.
```

The weekly run then starts with the rules already written down.